**`build-manifest.mjs` with an Entra gateway credential**

`build-manifest.mjs`, a script in the `claude-for-msft-365-install` plugin, generates the Claude Office add-in manifest. This invocation builds the `office` manifest (Excel, Word, PowerPoint) so that the user's Microsoft Entra access token serves as the gateway credential:

```bash
node "${CLAUDE_PLUGIN_ROOT}/scripts/build-manifest.mjs" office manifest.xml \
  gateway_url=https://llm-gateway.your-org.example \
  entra_sso=1 \
  graph_client_id=<client-app-guid> \
  entra_scope=api://<resource-app-guid>/access_as_user \
  gateway_auth_source=entra
```

The `gateway_url` value is a placeholder for the organization's own gateway. `graph_client_id` takes the client app's GUID, while `entra_scope` names the `access_as_user` scope under the resource app's GUID.